To present a trial simulation as a chain of stages, Claude records for each one what is drawn or computed and why (a 2-4 sentence `description`), the exact equation or sampling rule in LaTeX-style text (`math_detail`), the parameter ids involved (`params_used`) and the `simulate.py` functions behind it (`code_ref`). Every stage also gets an `id`, a `label` (4 words maximum), a `sublabel` (10 words maximum) and one `category` from "input", "transform", "trial", "analysis" and "output". The ordered list, usually 8-14 stages long, is `flow.json`, requested by the Clinical Trial Forecast skill's `sim_finalize` prompt in anthropics/life-sciences.